As an agent types in a help-desk console, the Java backend asks Claude for a suggested reply. Each new sentence makes the earlier suggestion useless. The code discards late answers when they come in, but the outdated requests still run to the end.

With the Anthropic Java SDK on Java 9 or later, canceling the future of an asynchronous call does more than drop the result. It aborts the HTTP request behind the call, and it stops any retries. The console keeps the `CompletableFuture` that the call returned and cancels it before starting the next request:

```java
CompletableFuture<Message> pending = client.async().messages().create(params);

// The agent typed more, so this suggestion is stale
pending.cancel(true);
pending = client.async().messages().create(newParams);
```

Here `params` and `newParams` are `MessageCreateParams` objects for the old and new text. The behavior depends on the Java version, so a deployment on Java 8 should not count on it.